Support staff at a kitchen-remodeling quote tool answer every failed Claude connection with "please try again." Some contractors succeed the second time, and others write back that they said no on purpose. Claude Platform OAuth (in beta, so details can change) separates these cases in the `error` query parameter that `auth.claude.com` adds to the app's redirect URI.

A value of `server_error` means that `auth.claude.com` failed to process the request, and asking the person to try again is the right response. A value of `access_denied` means that the person either declined or can't approve this request. Since that one value covers both a refusal and an inability to approve, the tool's message for it shouldn't assume that the contractor chose to decline.